**A valid token that still isn't allowed in**

Sometimes a Claude Code plugin presents a valid token and the MCP (Model Context Protocol) server refuses anyway, because the token's permissions fall short. The things to examine are the scopes or permissions attached to the token and the workspace or tenant ID in use, and an administrator may have to approve access. In plugin-dev's authentication reference for MCP servers, this is the diagnosis and remedy for the error 403 Forbidden.